**`--marketplace` for installing from a path**

The `--marketplace` option on a Claude Code plugin install takes the source of a marketplace, the catalog that the plugin comes from. Use it when `/plugin install <path>` fails with `Marketplace "<name>" not found`: name the plugin in the command and pass the path through `--marketplace` instead. In the shell, the form is:

```shell
claude plugin install <plugin> --marketplace <source>
```

A local path given as the source starts with `./`, `../`, `/`, or `~`.